Every new bug report lands on Wei's desk with a one-line description and no sense of scale. As support triage lead for a banking app, he spends his mornings working out what the customer saw and whether it is one person or hundreds.

"Bug scoping" is one of the scheduled tasks that Fullstory suggests in the listing for its Claude connector, and it covers those steps. When a new ticket arrives, Claude opens the session behind it, diffs the screen at the moment it broke (compares how it looked before and after), and counts who else hit the same bug. Wei would add Fullstory to Claude and give it this as a standing job. The results link to Fullstory, so he can check the session and the count before assigning priority.